**Support thread: "Foundry refuses a setting that my model supports"**

**Customer:** We call Claude Opus 5.5 through Microsoft Foundry and want fast mode, the premium option for quicker output. Opus 5.5 supports it, yet our `claude-opus-5-5` deployment answers `speed: "fast"` with an error. Is Foundry unsupported?

**Support:** Microsoft Foundry is supported. It is one of four platforms with fast mode, next to the Claude API, Claude Models on Google Cloud (Anthropic managed) and Claude Models on Google Cloud (Google managed). Which models have it depends on the platform. The error comes from your deployment. A Foundry deployment rejects any `speed` value that the deployment itself does not support, whatever the underlying model can do, and a `claude-opus-5-5` deployment does not accept `"fast"`.

**Customer:** So where does the setting go?

**Support:** Nowhere in the request. On Foundry the deployment fixes the speed, and fast mode has model IDs of its own:

| Model | Fast mode model ID on Foundry |
| --- | --- |
| Claude Opus 5.5 | `claude-opus-5-5-fast` |
| Claude Fable 5.2 | `claude-fable-5-2-fast` |
| Claude Mythos 5.2 | `claude-mythos-5-2-fast` |

Point your traffic at a deployment of `claude-opus-5-5-fast` and drop the `speed` field.

**Customer:** A colleague insists that `speed: "fast"` is correct.

**Support:** It is correct outside Foundry, and its position varies by product. A Messages API call carries `speed: "fast"` on the request itself. In Managed Agents it belongs on the agent's model object.

**Customer:** We may add the Google managed platform later. Anything unusual there?

**Support:** On Claude Models on Google Cloud (Google managed), rate limits and quotas are managed by Google Cloud.